# Questions developers ask about `status` on Claude tool results

Async tools on the Claude Messages API let an application answer a slow tool call at once and deliver the outcome afterward in a late result, which is another `tool_result` block for the same call. The feature needs no beta header of its own, and it depends on the `status` field of `tool_result`.

**My first result says "still working" in its text. Can I send the output later?**
Not if that block has no `status`. A first result without the field is final, whatever its `content` says, and the call takes no late results. Among `running`, `completed` and `failed`, `running` alone makes a call async.

**Are `completed` and `failed` reserved for async calls?**
No. Any tool that your application runs may carry either value on its first result. A call answered that way doesn't require the wait tool, the `wait_20261101` entry in `tools` that Claude calls when it has nothing to do or say until a result arrives. That entry becomes mandatory once `messages` contain a running or late result.

**Can I keep `is_error: false` beside `status` for clarity?**
No. One block can't hold both fields, and their values make no difference, so `is_error: false` breaks the rule as well. This block is valid:

```json
{ "type": "tool_result", "tool_use_id": "toolu_01", "status": "completed", "content": "3 rows updated." }
```

**Does any of this work in batch processing?**
No. A `tool_result` block in batch processing can't include `status` with any value, so code shared between batch and non-batch requests has to omit the field on the batch path.